`allowRead` and `allowWrite`, the Claude Code sandbox lists of paths that may be read or written, changed their handling of trailing spaces in version 2.1.349, released December 16, 2026. On macOS, Linux and WSL, a path ending in a space opened only that exact name, space included. Users were advised to remove stray spaces from these paths.